**Q: What happens in Zapier for Sales when a prospect books time on my calendar?**

The plugin's meeting-booked component takes over. Its description on the Claude marketplace says it acts through Zapier on new bookings from three scheduling tools: Calendly, Chili Piper or SavvyCal. For a new booking it does four things. It creates or updates the deal in the CRM, assigns an owner, alerts Slack, and preps the rep with account context. The Zapier for Sales listing also says that tasks can be done once from a chat or run as an automation for every booked meeting.